1,000 workspaces is the default maximum for a Claude Platform organization, where a workspace is a division used to separate projects, environments or teams. The count skips the default workspace, which every organization has, and it skips workspaces that have been archived. The number is a default: an organization that needs more workspaces should contact its account team.